**`LastMessage` and `lastMessage()` can be stale after a refusal**

`thread.LastMessage` (C#), `thread.LastMessage()` (Go), `thread.lastMessage()` (Java) and `$thread->lastMessage()` (PHP) give the finished response of a streamed turn on a Claude SDK message thread helper, a beta feature. A refused turn, one with `stop_reason: "refusal"`, is the exception. After it, the accessor still holds the response of the turn before, and it holds nothing when the refusal came on the first turn. The refusal has to be read from the stream's events.